**Preventing an AttributeError during cleanup in the browser-use-demo**

An `AttributeError` in the cleanup method was one of the problems addressed on 10/6/25 in Anthropic's browser-use-demo, the Playwright-based browser automation quickstart for Claude in anthropics/claude-quickstarts. The cause was an attribute that the constructor had not set. The remedy, recorded in the demo's changelog for `browser_use_demo/tools/browser.py`, was to add the missing initialization to the `__init__` method. The attribute in question was `cdp_url`.